**Validating a zipped marketplace: 32 MB and one form part**

A Claude Enterprise organization that checks a zipped plugin marketplace through the Plugins API has 32 MB to work with. Going over it, in the file part or in the declared body length, produces `413`; the remedies are a smaller archive or validation by repository URL. The request shape is strict as well: `multipart/form-data` holding a single named file part called `archive` and nothing else, or the answer is `400`. The endpoint is `POST /v1/organizations/plugin_marketplaces/validate_archive`, called from the Python SDK like this:

```python
client = anthropic.Anthropic()

with open("marketplace.zip", "rb") as archive:
    report = client.organization.plugin_marketplaces.validate_archive(archive=archive)
```